**Q: Baton shows as installed on my laptop, so I can assume it's working, can't I?**

Not on that evidence alone. The Baton plugin for Claude Code separates being installed from having hooks that actually run, and it includes a skill, `baton-doctor`, to test the second. That skill checks that Baton's hooks run on this particular machine and shows when each hook last ran. One of the situations it is meant for is yours: a person asking whether Baton is working. The hooks matter because they keep every Baton task as a folder with a logbook. There are four of them: `PostToolBatch`, `SessionStart`, `Stop` and `UserPromptSubmit`.